A request to start Smart Summary, the AI-generated meeting summary in Zoom, can fail in two ways for an app on the Zoom Meeting SDK for Windows: the host or cohost declines it, or it times out. According to the Zoom plugin's example in Anthropic's knowledge-work-plugins repository, one boolean named `bTimeout` distinguishes them, with false for a decline and true for a timeout. The app reads that value in this callback:

```cpp
void onFailedToStartSmartSummary(bool bTimeout) override
```